OTPM, or output tokens per minute, is the Claude API rate limit on model output. It applies in real time and counts only the tokens that the model generates. Because of that, a higher `max_tokens` value has no rate limit downside. The parameter is spelled `maxTokens` in the Java and PHP SDKs and `MaxTokens` in the C# and Go SDKs.